The practice-area guide template of `/legal-clinic:build-guide`, a skill in the legal-clinic plugin of Anthropic's claude-for-legal repository, fixes the layout of the guide a clinic's supervising attorney authors. Its header gives the date of the last update and the supervising attorney's name, which comes from the plugin's CLAUDE.md file. Five headed parts follow:

```markdown
**Last updated:** [date]
**Authored by:** [supervising attorney name from CLAUDE.md]

## Intake
## Pedagogy posture
## Review gates
## Cross-plugin checks
## Local rules and jurisdiction
```

The content under each heading is left out of this excerpt.